**Q: Can I switch off Claude Code's memory and give Claude standing instructions for Code sessions in Claude Desktop, all from the Enterprise Admin Console?**

Yes, with Claude Desktop 20.24353.0 or later. Enter JSON under **Organization settings > Products > Claude Code** and click **Save changes**:

```json
{
  "autoMemoryEnabled": false,
  "claudeMd": "Run the test suite before committing."
}
```

With `autoMemoryEnabled` set to `false`, Claude Code's own memory is off in Code sessions on the computer. Claude follows the `claudeMd` text as instructions in those same sessions. Values that you saved earlier apply as well, so review the page before people update. On a computer that has Claude Code managed settings, add `"parentSettingsBehavior": "merge"` to them, or Claude Code ignores most of the JSON in Code sessions.